The Messages API's `task_budget` is advisory. It is counted in tokens, and the model uses it to pace itself within one agentic loop. The platform does not enforce it as a spending cap. That sets it apart from a session budget in Claude Managed Agents, which is hard, denominated in dollars (the amount is given in cents, so "500" is $5), enforced by the platform and scoped to one session. The two features share the word "budget" but are not the same thing.